A developer at an event-ticketing company notices that her agent's sessions have become slower to start. She recently gave every agent the company's full catalog of playbooks, from venue setup to refunds, on the theory that extra knowledge costs nothing.

Those playbooks are skills in Claude Managed Agents (beta), and each one has a cost in two places. Every skill added takes a modest share of the session's context window, because it brings instructions and metadata that help the model use it. Mounting more skills also lengthens the time the session's sandbox takes to start, which matches her symptom.

The fix is to trim each agent's `skills` array to what its task needs. The refunds agent keeps the refund playbook and loses venue setup. A session supports up to 500 skills, but each mounted skill still carries these costs.